Every time a developer starts her local copy of the team's Zoom event listener, the staging server stops receiving events. Both copies were configured with the same subscription ID, and she wants to know why one knocks out the other.

The connection limits table in the Zoom plugin's WebSocket guide, from Anthropic's knowledge-work-plugins repository, explains it. According to the guide, Zoom allows 1 WebSocket connection per subscription, and opening a new connection closes the existing one. A subscription is identified by the `subscriptionId` parameter in the connection URL, the WebSocket subscription ID from Marketplace. When her laptop connects with that ID, Zoom closes the connection that staging was holding. The practical consequence is that only one process at a time can stay connected on a given subscription, so she stops the staging listener before testing locally.